Finance staff at a translation-memory vendor ask for a nightly reconciliation job. Its purpose is to catch requests meant for an agency's account that quietly landed on the vendor's bill because the agency couldn't pay.

That fallback doesn't exist in Linked billing on Claude Platform (beta). When a request sets `billing_policy` to `{"type": "billing_policy", "bill_to": "user_profile"}` and sends the `user-profiles-billing-2026-10-01` beta header, the Claude API either bills the customer or refuses the request. It never bills the vendor instead.

The effort is better spent handling refusals. On `/v1/messages`, a refused request carries its code in `error.details.error_code`, with values such as `user_profile_billing_not_authorized`, `user_profile_not_billable` and `linked_organization_spend_limit_reached`. The vendor's back end can read that field and tell the agency why the translation didn't run. A billed request that succeeds returns a normal response that doesn't say who paid.